**Q: My tool gets called twice with identical arguments when Claude uploads a file. How do I know which call I'm handling in TypeScript?**

Check `ctx.mcpReq.requestState()` in your `tools/call` handler. With the experimental MCP File Uploads and Downloads extension, the first call asks your server for an upload target, and the second repeats the arguments and adds the `requestState` string that you issued. A return value of `undefined` means the first call, and anything else means the second. Anthropic's sample on `@modelcontextprotocol/server` 2.4.0 branches this way, where `declared` holds the call's extension settings:

```ts
const state = ctx.mcpReq.requestState();
return state === undefined
  ? await firstCall(request.params, ctx)
  : await secondCall(request.params, declared, ctx, state);
```

The first call can arrive more than once, and a second call doesn't prove that the bytes arrived.